**Minimum number of example chats for a Claude support bot prompt?**

At least 4–5. Anthropic's customer support agent guide treats that as a floor, and its Python Acme Insurance chatbot includes five in a string called `EXAMPLES`.

Each one should be a "good" interaction, meaning it represents the exchange you would ideally want a customer to have. The samples are there to guide Claude's responses, so choose them from your ideal cases.

They can carry more than plain answers. Guardrails and tool calls are both allowed elements. In the Acme set, one sample politely declines a request for commercial insurance, which the company doesn't sell. Another gathers vehicle and driver details and announces that the quoting tool will be used.